**Q: I assume that when datapack-builder adjusts a reported figure, it leaves a trail I can follow back to the original number. Is that right?**

Yes. The datapack-builder skill in the investment-banking plugin of Anthropic's financial-services repository requires an adjustment schedule that covers every normalization. For each one, Claude is told to document what was adjusted and why, cite where the data came from, quantify the dollar impact by year, assess the recurrence risk, and show the calculation from the reported figure to the adjusted figure. The form of the citation depends on where the data originated. Documents are cited by page number, web pages by URL, and data from MCP servers by server reference.